Picking a listed Fable, Opus, Sonnet, or Haiku model means the choice of platform does not affect whether Claude can script your tool calls. A common core of 15 such models appears for programmatic tool calling on the Claude API, on Claude Platform on AWS, on Claude Models on Google Cloud (Anthropic managed), and on Microsoft Foundry (hosted on Anthropic). Totals still differ (19, 15, 18, and 18 in that order), and the entire gap comes from the Claude Mythos models.